Omar, a product lawyer, asks Claude for a quick call on a feature and adds that he plans to post the reply in the company-wide announcements channel. He has not thought about whether that keeps the advice protected.

The `is-this-a-problem` skill in the product-legal plugin of Anthropic's anthropics/claude-for-legal repository includes a destination check for this. Before producing output, Claude asks whether a named destination is inside the privilege circle, meaning the audience with whom sharing keeps the protection. According to the skill, public channels, company-wide lists, counterparties or opposing counsel, vendors, and clients (for work product) waive it.

When the destination looks outside the circle, Claude is to flag it and offer three options: a privileged version for legal only, a sanitized version for the broader channel, or both. The skill tells Claude not to silently apply a privileged header and then help paste it where the header won't protect it.